**Checking request size before paying for it**

Some large context dumps are not useful enough to justify their token weight, and it helps to know the weight in advance. The Claude API can report exactly how many input tokens a request contains with no inference run. An application can then let the payload through, cut it down or refuse it. This check is the token counting endpoint, exposed in Anthropic's Python SDK as `client.messages.count_tokens`. One limit applies: server tools like the tool search tool are rejected by it.